After a cloud account is linked in the Verification Portal for Claude Platform, Anthropic shares your existing user profiles with that account, and two statuses report on this work. While sharing is still running, the **Linked accounts** page shows **In progress**, and you simply wait. When sharing has stalled, it shows **Taking longer than expected**, which calls for your account team or Anthropic support if it doesn't clear. The link itself is in place under either status.